# How to ask Claude about a GitHub repository in a chat

These steps use the GitHub integration in the Claude apps to give one conversation a repository to read.

## Connect your GitHub account first

A chat offers **Add from GitHub** only after your GitHub account is connected to Claude.

1. Open the integration's page at https://claude.ai/customize/connectors/integration-github.
2. Select **Connect** or **Add**. The page shows one of the two for GitHub.

On Team and Enterprise plans, connecting is possible only while GitHub is turned on for your organization.

## Add the repository

1. In the conversation, select **+** at the lower left of the message box.
2. Select **Add from GitHub**.
3. Search the repositories you have access to, or paste a repository URL.
4. Select **Add repository**. The repository's URL appears in your message.
5. Send your question.

## Ask something that depends on the code

Good first questions are ones that can only be answered by reading the repository, for example:

- "Explain how request authentication works in this repository"
- "Where is the retry logic, and what happens when it gives up?"

## When you want changes made

The GitHub integration lets Claude read your code. If the answer about retry logic reveals a bug and you want Claude to edit the code, run commands, and open a pull request in the repository, use Claude Code for that work.